Full administrative control of a customer-managed encryption key (CMEK) on Claude Platform on AWS stays with the AWS account that hosts the organization. The sample AWS KMS key policy arranges this by allowing `kms:*` on `"Resource": "*"`, unconditionally, to the principal `arn:aws:iam::<AWS_ACCOUNT_ID>:root`. That account's ID replaces `<AWS_ACCOUNT_ID>` in this principal and in each other spot where the placeholder appears, such as the `aws:SourceArn` values. The statement's `Sid` is `AccountRootAdmin`.